**My admin just enabled Claude Code's Code Review. Do I need to configure something on my end or kick off each review by hand?**

Neither is necessary. After an admin has enabled Code Review, Claude Code's pull request review feature, reviews run automatically on new pull requests, and developers have nothing to configure. The setup work belongs to the admin, who enables Code Review in the Claude Code settings, installs the GitHub App and chooses which repositories get reviewed. This is how Anthropic described the developer experience when Code Review became generally available for Team and Enterprise plans on October 15, 2026.